**My Managed Agents roster includes `{"type": "self"}`. Does the coordinator see an agent called "self"? And can two roster agents share a name?**

No on both counts. In a Claude Managed Agents (beta) multiagent session, the roster lists the agents that the coordinator can spawn, and `{"type": "self"}` stands for the coordinator itself. That entry is presented under the coordinator's own name, so a coordinator named "Engineering lead" sees a roster item called "Engineering lead". Names have to be unique across the whole roster, and you should not give any agent the name `self`. Because the coordinator picks agents by name and description, give the coordinator's own `description` a line about what a copy of it can do, for example owning one independent change.